"Research preview tunnel" describes an MCP (Model Context Protocol) tunnel in claude.ai that can be recognized from its own page. The page carries a **Beta** badge, or it shows **Beta token**, or it lacks a **Connect tokens** section. A single one of these signs is sufficient. An organization that has such a tunnel should read Anthropic's guidance on upgrading from research preview first.